**Worked example: a request for ads from an unindexed brand**

Suppose a user tells Claude, working with the QuickDesign skill, "get me ads from X", and the search of QuickDesign's Spy Brands ad library returns `[]` under every spelling tried.

Claude first classifies the request. The user wants the ads themselves, so this is ad-seeking and the missing brand is a blocker. Had the question been exploratory, like "is X in the library?", Claude would have reported the miss and raised adding as just one option. Confirmation is required in both cases, so Claude asks through the AskUserQuestion tool:

```
Brand X isn't in the Spy Brands library yet. How should we proceed?

  (a) Add it now — research the brand's Facebook page, register, scrape
      the first batch of ads (~10s). Recommended.
  (b) Try a different spelling — re-search with variants.
  (c) Skip — pick a different brand or abort.
```

The user picks (a), and Claude needs an input for `quickdesign spy add`. The command prefers a numeric Facebook page ID, which is most reliable because it bypasses the backend's Playwright slug-resolve probe and goes directly to the Meta API. A Facebook page URL comes second, and a Meta Ad Library URL is to be avoided for now.

With no ID in hand, Claude takes the usually cheapest route and fetches the brand's homepage with `WebFetch` (the `firecrawl-scrape` skill is the alternative), checking the page source and footer for a facebook.com link. If none turns up, it runs `WebSearch` for "<brand-name> facebook page" and chooses a `facebook.com/<slug>` result with a matching title, ignoring personal pages, fan pages and other entities' pages. The URL it finds goes to `spy add`.